**Worst case: someone on our team deletes the Google Cloud KMS key that we gave Claude. Anthropic support can restore the data, right?**

No. With customer-managed encryption keys (CMEK), Claude data is protected by a key that lives in your own Cloud KMS, and once that key is deleted, Anthropic can't recover the data it protects. The rule is identical in both products: it covers a key attached to a Claude Platform workspace and a key added to a Claude Enterprise organization.

You can't move off the key ahead of a planned deletion either, since neither product lets you remove or replace it. Treat the key as something that has to exist for as long as you need the data, and make sure that everyone with admin rights on it knows Claude depends on it.